**Q: I raised the skill listing budget in Claude Code, yet my long description still gets cut off. Shouldn't a bigger budget fix that?**

Not by itself, because a second limit applies to each skill. In the listing of skill names and descriptions that Claude Code loads into context, an entry's `description` and `when_to_use` text together are capped at 1,536 characters, whatever the overall budget is.

You have two ways to respond. One is to trim both fields in `SKILL.md` and put the key use case first so that it falls within the cap. The other is to change the cap itself, which the `skillListingMaxDescChars` setting controls.